A second-year doctoral student has repeated the same failing experiment for four months, and each attempt has simply meant more hours at the bench. She wants guidance on what to do other than try harder.

Anthropic's knowledge-work-plugins GitHub repository holds a file written for this position. Inside the Bio-Research plugin, the scientific-problem-selection skill includes a reference file, `07-problem-inversion.md`, titled Skill 7, "Problem Inversion Strategies" ("Turn It On Its Head"). Its advice for a stuck researcher is to stop pushing harder on the current approach and try inverting the problem. It provides three concrete strategies for getting around obstacles by reframing them. The student can find it at `bio-research/skills/scientific-problem-selection/references/07-problem-inversion.md` and apply it to her stalled experiment.